**Q: I'm a bit nervous about letting an AI loose on my clients' books. With the Intuit Accountant Suite plugin for Claude, do I get a say before things happen, and can I see afterward what was done?**

You get both, according to the plugin's listing in the Claude marketplace. Before work happens, you choose which actions need your approval, so the decision about what requires a sign-off belongs to you. Afterward, there is a full audit log of completed work, which is a record of what was done. The listing states it this way: "You choose which actions need your approval, with a full audit log of completed work." The plugin also brings your firm permissions into Claude and keeps the same role-based access when you switch clients.